`.claude/hillclimb/<flow>/baseline/` is the default output directory when a Claude app eval starts fresh, where `<flow>` names the app flow under evaluation. If the hillclimb loop is run later, it adds siblings `v1/`, `v2/` and so on under the same parent. A results layout the developer already likes can stay, provided each case carries the full transcript, `usage`, cost and grade from the same model call.